One gym chain's newsletter generator stops working about an hour after setup. The developer of the fitness-marketing product checks what was saved when the chain agreed to pay for its own Claude usage and finds an access token but nothing to renew it with.

In Linked billing on Claude Platform OAuth (a Beta Service), a customer's access token lasts at most 1 hour, and the missing piece is a refresh token, which is traded for new tokens. Two conditions produce one. The app must have **Offline access** turned on, and the customer must approve `billing:attribution offline_access`.

If the gym chain approved without `offline_access`, the developer confirms that Offline access is on and asks the chain to approve again. The second approval delivers a refresh token and replaces the chain's connection, the record tying its Claude organization to the app's user profile. No unlink is required first.